**Has any support company said Claude made it rethink which models it runs?**

John Wang, a co-founder quoted on Anthropic's customer support solutions page, said so directly: "Claude performed so well that we're reevaluating our entire model infrastructure." He gave two reasons. In his words the reasoning capabilities are "significantly better," and the conversational tone "feels much more natural even out of the box." Wang described a reevaluation that was under way when he spoke, not a finished migration. His quote names neither the Claude version his company tested nor the models it was compared against.